Page size on the Claude Admin API's legacy `usage_report/messages` and `cost_report` is set by `limit`, which counts time buckets rather than rows.

| Bucket width | Default | Maximum |
| --- | --- | --- |
| `1d` | 7 | 31 |
| `1h` | 24 | 168 |
| `1m` | 60 | 1,440 |

`cost_report` is daily. For a complete read, follow `next_page` for as long as `has_more` is true. Fetching those pages quickly is fine, but repeated polling of the reports should stay at about once a minute.